"Model IDs and versioning" is the Claude Platform page that explains how model IDs, aliases, and pinned snapshots work. A model ID is the string that identifies a model, such as `claude-sonnet-5-5` for Claude Sonnet 5.5 on the Claude API. The page is located at https://platform.claude.com/docs/en/about-claude/models/model-ids-and-versions and treats all three topics together.